# Test Plan: A Custom Tool Handler for Claude Managed Agents (Python SDK)

A custom tool in Claude Managed Agents is run by your client. The session announces each call with an `agent.custom_tool_use` event, whose `evaluated_permission` field decides the response. These four cases check a handler by recording what it passes to `client.beta.sessions.events.send` (the SDK's beta namespace) and whether it invokes `call_tool(name, input)`, a function you write.

**Case 1: permission is `"allow"`.** Expect the tool to run and exactly one event to go out:

```python
client.beta.sessions.events.send(
    session.id,
    events=[{
        "type": "user.custom_tool_result",
        "custom_tool_use_id": event.id,
        "content": [{"type": "text", "text": call_tool(event.name, event.input)}],
    }],
)
```

**Case 2: permission is `"ask"` and the user approves.** Expect two events, and assert their order. The first is a `user.tool_confirmation` with `"result": "allow"`. The client then runs the tool itself and sends a `user.custom_tool_result` holding the output. Fail the test if `call_tool` ran before the confirmation was sent, or if the handler stopped after confirming.

**Case 3: permission is `"ask"` and the user refuses.** Expect this event and no other:

```python
{"type": "user.tool_confirmation", "tool_use_id": event.id, "result": "deny"}
```

`call_tool` must have zero invocations, and no `user.custom_tool_result` may be recorded.

**Case 4: the call arrives already denied.** Expect silence from the client: no tool run and no send. The server answers such a call itself.

Cases 3 and 4 both end without the tool running, yet they differ in traffic. A refusal by your user has to be reported with a confirmation, while a call that was evaluated as denied needs nothing from you.